**Someone mentioned "organization-level routes" in Claude Models on Google Cloud (Anthropic managed). I've only ever worked inside one workspace, so what are those, and does my Claude User role reach them?**

Organization-level routes act on your Anthropic organization as a whole instead of on a single workspace. In Claude Models on Google Cloud (Anthropic managed), that organization is the one created for your Google Cloud project during setup. Your `roles/claude.user` role covers reading, creating and changing workspace resources, such as files and batches. The permissions checked on the organization come with `roles/claude.admin` (Claude Admin), which allows everything Claude User allows and adds those organization permissions on top. Among the three predefined roles, Claude Admin is the one to request for organization-wide work.